**Q: Which Claude Code notifications cover an MCP server asking me for something?**

Those requests are called elicitations, and Claude Code's `Notification` hook event has four matchers for them:

- `elicitation_dialog` fires when an MCP server opens an elicitation form and you haven't typed for about six seconds.
- `elicitation_url_dialog` fires when an MCP server asks you to open a browser URL, also after about six seconds without typing.
- `elicitation_complete` fires when an MCP server reports that a URL-mode elicitation is complete.
- `elicitation_response` fires when an elicitation response is sent back to the server.

If the goal is an alert that a server is waiting on you, the first two are the ones to put in the hook's `matcher` field. The other two mark later steps in the exchange.